**CLI logins work, so I told the team that the console on our self-hosted Claude Managed Agents server would let them in too. Was that premature?**

Somewhat. The console on your server signs people in through the same identity provider application that you registered for terminal login, the native ("public") one behind `cma-server-admin login`. That part is already done, and you can reuse the application.

Working terminal login doesn't complete the console, though. Its sign-in setup is a separate task that you still have to finish before pointing people to it. In practice, the order is to register the application, add `login_client_id` and `login_scopes` to the issuer entry, restart the servers, and then finish the console's own sign-in setup.